**Q: Checking something before I rely on it. When a vendor sends a credit memo, ap-processor records it separately instead of quietly shaving the amount off some other invoice. Do I have that right?**

You do. Under the coding rules of the ap-processor skill in Anthropic's small-business plugin, a credit memo is recorded as a negative bill against the same vendor. The accompanying instruction to Claude is "Never net it silently into an unrelated invoice." The credit therefore gets its own entry under the vendor that issued it, and the amount of an unrelated invoice is left as billed. Credit memos are one of the categories that the rules single out as routinely going wrong.